**Are there plain find-and-replace renames in the `anthropic` Python 0.x to 1.x upgrade, apart from the HTTP types? I'm writing a codemod.**

Two names inside the SDK were renamed, and the old spellings are removed in 1.x:

| 0.x name | 1.x name |
|---|---|
| `anthropic.types.beta.BetaBase64PDFBlockParam` | `anthropic.types.beta.BetaRequestDocumentBlockParam` |
| `anthropic.lib.tools.agent_toolset.READ_MAX_BYTES` | `anthropic.lib.tools.agent_toolset.DEFAULT_MAX_FILE_BYTES` |

Each stays in the module where it lived. `BetaRequestDocumentBlockParam` is identical to the type it replaces, so the values you build need no reshaping. Have the codemod rewrite every reference as well as the import lines, because both break. Leave `anthropic.HUMAN_PROMPT` and `anthropic.AI_PROMPT` out of the mapping, since those two were removed with no replacement.